**Q: Since memories are a beta feature, I have to put `agent-memory-2026-07-22` into `betas` myself when I use the `anthropic_beta_memories` data source, don't I?**

No. The `anthropic_beta_memories` data source in the Anthropic Terraform provider always sends `agent-memory-2026-07-22` in the `anthropic-beta` header, whether or not you set anything. The optional `betas` argument, a list of strings, is for further values. Whatever you list there is sent in addition to `agent-memory-2026-07-22` and in addition to any `betas` configured on the provider itself. If you have no extra beta values to send, leave the argument out.